Raj, a developer at a motor vehicles agency, wants the newest version of the Claude Code command-line tool. He runs the usual commands, and no new version arrives:

```bash
claude update
claude install
```

The cause is the **Block automatic updates** setting in Claude for Government. In a breaking change, release 2026.11.24.1 extended that setting to cover the Claude Code command-line tool, in organizations whose **Config** page has a **Claude Code** section. Where the setting is on, `claude update` and `claude install` install nothing. Raj's organization meets both conditions: its **Config** page has that section, and an administrator turned the setting on. New versions in such an organization should be distributed with a package manager, so Raj asks the platform team to publish the version he needs through theirs and installs it from there.